**Bringing several broken tool connections back at once**

Rosa, a backend developer, returns from lunch to a Claude Code terminal session and finds that her database, issue tracker and monitoring connections have all failed. She has been fixing them by opening a menu and reconnecting each one in turn.

Those connections are MCP servers, the Model Context Protocol integrations that give Claude Code access to external tools and data. Claude Code has one command that retries them together. At the Claude Code prompt, Rosa runs:

```
/mcp reconnect all
```

The command retries every MCP server that failed and every server that needs authentication. It is meant for an interactive terminal session, and it requires Claude Code v2.1.284 or later, so Rosa should confirm her version if the command isn't available.